# Design note: where Claude Code 2.1.299 tightened what may run

Four changes in Claude Code 2.1.299 (October 14, 2026) concerned the point at which an action is permitted.

## Plugin hooks that cannot answer
Some actions can be blocked by a plugin hook. The release settled the case where such a hook cannot be handed the action, or cannot hand back its answer: the action was refused, where letting it through was the alternative. When the tool had already run, Claude Code withheld its result.

## Prompt hooks before expansion
A skill or custom slash command can embed shell commands. `UserPromptSubmit` hooks were moved ahead of the expansion of a skill or command, so a hook that blocked the prompt stopped those embedded shell commands as well. A related change applied to a `UserPromptSubmit` hook declared in a skill's own front matter. It first ran on the prompt after the one that invoked the skill, so it does not screen the invoking prompt.

## Cowork cloud sessions
In auto mode, a `PermissionRequest` hook lost the ability to approve shell commands or subagents; those prompts waited or were denied. One change went the other way. Outside auto mode, when the safety classifier flagged a Claude in Chrome action on an approved site, the user was asked where the action had earlier been refused. That did not hold when managed settings applied.

## The pasted resume line
On exit, Claude Code prints a command for resuming the session. It began using the session ID in place of the session name, so no text in a name could execute on paste. Worktree sessions got the short flags `-w` and `-r` when the long ones did not fit the terminal.